Marisol runs a small pottery studio and has just created a Discord bot so she can message Claude Code from her phone between kiln loads. She has a long token on her clipboard and two questions: where does it go, and who else could talk to the assistant?

The Discord plugin in Anthropic's `claude-plugins-official` GitHub repository includes a skill for exactly this, named `configure`. It is user-invocable, so Marisol can type it herself:

```
/discord:configure
```

The skill saves the Discord bot token and reviews the access policy, meaning the rules on who may reach Claude through the bot. It is meant for when a user pastes a Discord bot token, asks to configure Discord, asks "how do I set this up" or "who can reach me," or wants to check channel status. Both of Marisol's questions fall under it.